On the first morning of the month, a school district's technology coordinator, Rafael, opens the chart of Claude's Slack spending and finds it blank. Teachers have been tagging Claude since breakfast, so he starts drafting a support request.

The blank page is expected. The Claude Tag analytics page at `claude.ai/analytics/claude-tag` refreshes once a day, which means today's activity appears tomorrow. It also means that a new month stays empty until its first complete day. Rafael can come back after that day has ended and the page has refreshed, and he will see channel spend split into the Engaged, Proactive, Scheduled and Monitoring categories. The same one-day lag applies whenever he checks on work that Claude did earlier the same day.